If your OAuth client is confidential and sends its secret in the request body, an MCP credential of type `mcp_oauth` in a Claude Managed Agents (beta) vault has to declare that method:

```json
{ "token_endpoint_auth": { "type": "client_secret_post", "client_secret": "..." } }
```

A confidential client that passes the secret through HTTP Basic auth uses `{"type": "client_secret_basic", "client_secret": "..."}` instead, and a public client without any secret uses `{"type": "none"}`. These three options form the discriminated union at `refresh.token_endpoint_auth`.